Had a Model Context Protocol (MCP) server answered immediately with task metadata, progress updates would have needed to continue after the response, while the task kept running. That would have widened the implied sense of "operation", which ends when the response is sent. SEP-1686, the Tasks proposal created on 2025-10-20 and preserved as a historical record, avoided the expansion by leaving progress notifications bound to the original request, and it recommended that a future SEP clarify the term. For task-based progress added later, it pointed to the metadata key `modelcontextprotocol.io/related-task` as the way to make the association.